`target_type` is an optional query parameter of List Plugin Shares (`GET /v1/organizations/plugins/{plugin_id}/shares`), an endpoint of the Claude API's Plugins API for Claude Enterprise organizations. It limits the results to shares with one kind of target. Its three values are `organization` for shares with every member, `rbac_group` for shares with one RBAC Group, and `organization_member` for shares with one member.

```
GET /v1/organizations/plugins/{plugin_id}/shares?target_type=rbac_group
```